An odd-looking number, `7500`, catches the eye of a developer who just connected a board-game rules explainer on Azure Kubernetes Service (AKS) to the Claude API. He never typed it and wonders whether it is enough.

The value is `max_jwt_lifetime_seconds` on the federation issuer, the Workload Identity Federation record for his Microsoft Entra tenant. The **Microsoft Entra** tile of the Claude Console's **Connect workload** wizard sets it to `7500`, slightly more than 2 hours. With Entra Workload Identity on AKS, the pod gets `client_credentials` tokens, which last 60 to 90 minutes by default, so `7500` covers them.

That default is not guaranteed. A tenant token-lifetime policy or Continuous Access Evaluation (CAE) can extend the lifetime. He should decode a token and subtract `iat` from `exp`; if the result is above 7,500 seconds, exchanges fail until the setting is raised.